Monitoring server certificate renewal on a Helm-installed Claude Enterprise MCP tunnel (setup token or your own CA option) has a manual part and an alerting part. The manual part extracts `tls.crt` from the secret, decodes it and shows when it expires:

```bash
kubectl -n mcp-tunnel get secret mcp-tunnel -o jsonpath='{.data.tls\.crt}' | base64 -d |
  openssl x509 -noout -enddate
```

The command assumes the install name `mcp-tunnel`. The alerting part watches for failed Jobs from the CronJob that performs the renewal, `mcp-tunnel-cert-renew`.